**Q: I figured that since the multi-document agents example in the Claude Cookbook uses Claude, Claude also produces the embeddings for the vector indexes. Right?**

No, two different models share the work. In the "Multi-document agents" recipe (published March 2, 2024), Claude Opus 5.5 serves as the LLM, while the embeddings come from a Hugging Face model, `BAAI/bge-base-en-v1.5`. The Python setup in LlamaIndex looks like this:

```python
from llama_index.embeddings.huggingface import HuggingFaceEmbedding
from llama_index.llms.anthropic import Anthropic

llm = Anthropic(model="claude-opus-5-5")
embed_model = HuggingFaceEmbedding(model_name="BAAI/bge-base-en-v1.5")
```

The embedding class takes `model_name`, whereas the `Anthropic` class takes `model`. The recipe installs `llama-index-embeddings-huggingface` as well as `llama-index-llms-anthropic`, and it registers the embedding model as `Settings.embed_model`.